An estimator wants to look up stock by location and compare planned operation times with what jobs really took, all in one place. The `data-consolidate` skill in Claude for Manufacturing produces the consolidated dataset for this: one queryable workbook that follows `../../shared/contracts/consolidated-dataset.md`.

It has one tab per input entity, including:

- `inventory`, holding on-hand by part and location, not a single total on `parts`
- `ncrs`, where a nonconformance report (NCR) export was read
- `routings` and `operation_actuals`, where those sources exist

Anyone building on the workbook should rely on its structure rather than its file format. The skill describes XLSX as the v1 writer, not a commitment, and says the shape of the dataset is the contract.